**After moving our agent to Claude Opus 5.5 we sometimes get 400 errors. Our code swaps big search results for one-line summaries between tasks. Related?**

Quite possibly. That technique is a client-side prune. Anthropic tested one on an earlier model without preserved thinking: at each task boundary, the agent's code replaced every search result over 2,000 characters with a one-line extract.

It must not be used on models with preserved thinking, which include Claude Haiku 5.5, Claude Sonnet 5.5, Claude Opus 5.5 and Claude Fable 5.2. On these models, when your application edits an earlier turn, such as a tool result, the thinking blocks that already follow it become invalid, and the request can get a 400 error. Use server-side compaction in place of the prune.